**Email Finder and Email Validation in Enrichley, compared**

The Enrichley plugin for Claude, a tool for B2B (business-to-business) lead work, has two features that deal with email addresses. They differ in what they start from and in how they are charged.

| | Email Finder | Email Validation |
|---|---|---|
| Purpose | Finds and verifies work emails | Checks existing email addresses |
| Place in the workflow | Follows People Search, which finds decision-makers at target companies | Can be used on its own |
| Catch-all handling | Includes catch-all domains | Includes, by Enrichley's account, catch-alls that other tools leave "catch-all" |
| Charge | Only for verified emails | 1 credit per check for a standalone single email |

A catch-all domain is one that accepts mail sent to any address.

Enrichley describes Email Finder's method in two stages: it derives likely work emails from names and company domains, and then it checks them. More broadly, Enrichley states that its business contact data comes from third-party B2B data partners and from public sources, among them company websites, business registries and professional profiles.

Confirmation is the other practical difference. The plugin's general rule is that quotes are free, previews within the free allowance are free, and the user reviews the quantity and maximum credits and confirms before any paid search or enrichment run. Standalone single-email validation is handled differently: the 1-credit check goes ahead with no separate quote or confirmation.